Nineteen tools make up one Claude marketplace plugin for managing an M&A (mergers and acquisitions) data room. Four begin with "get": `getAccessControl`, `getMembers`, `getProjectOverview` and `getQAStatus`. Three begin with "list": `listFolderContents`, `listProjects` and `listSubscriptions`. Three begin with "update": `updateContent`, `updateMembership` and `updatePermissions`. Two begin with "manage": `manageQuestion` and `manageRole`. The remaining seven are `acceptDisclaimer`, `createContent`, `grantFeatureAccess`, `inviteUser`, `searchDocuments`, `setupProject` and `uploadContent`. This tool set belongs to the Datasite plugin for Claude.